**Rejecting input values that a browser driver cannot handle**

Limits on values are the driver's responsibility in the Anthropic Python SDK's browser toolset, since the SDK's check on `input` stops at types. A request to pause, or to hold a key, for more time than your backend allows will pass that check. The driver should compare the `duration` of a `wait` or `hold_key` call with its own maximum and answer an excessive one by raising `ToolError`.